An endpoint engineer's inventory scan turns up program files, including a Linux one, inside a Mac user's app data, and she wants to know whether they belong there. They are part of Claude Desktop on third-party (3P). Three folders in the application-data directory, `claude-code/`, `claude-code-fixed/`, and `claude-code-vm/`, hold the Claude Code binary, on macOS a copy of it that Code sessions can start from, and a Linux build of it for Claude's virtual machine (VM). That last item accounts for the Linux file. A fourth folder, `vm_bundles/`, contains a cached copy of the VM workspace bundle and the data disk that the app creates to hold tasks' home directories inside the VM. On macOS she finds them under `~/Library/Application Support/Claude-3p/`.